Choosing a model for a bicycle shop's parts advisor, a contractor needs numbers. Every call repeats the same catalog, so the price of storing and rereading that text matters as much as the headline input rate.

Prompt caching on Claude Platform has its own prices for writing a prompt prefix to the cache, with a 5-minute or 1-hour lifetime, and for cache hits that read it back. Per million tokens:

| Model | Base input | 5m write | 1h write | Cache hit |
| --- | --- | --- | --- | --- |
| Claude Fable 5.2 | $8 | $10 | $16 | $0.20 |
| Claude Mythos 5.2 (limited availability) | $8 | $10 | $16 | $0.20 |
| Claude Sonnet 5.6 | $2 | $2.50 | $4 | $0.10 |
| Claude Opus 5 | $5 | $6.25 | $10 | $0.50 |
| Claude Haiku 4.5 | $1 | $1.25 | $2 | $0.10 |

Base price does not predict hit price. Claude Fable 5.2 costs more than Claude Opus 5 for input but less per hit. Claude Sonnet 5.6 and Claude Haiku 4.5 share the $0.10 hit price.